When a member leaves the organization, Smart Reports (Claude's aggregate usage analyses) revokes that member's delegated scope itself, acting as a system actor. An organization admin can also set or revoke the scope, which defines the directory groups or the values of a single directory attribute the member may run reports on. Each of these changes appears in the Compliance API at `GET /v1/compliance/activities` as a `claude_insights_resource_access_updated` activity.